**Q: My app sends requests to api.anthropic.com with an API key. Anthropic runs that, so I must be on Google Cloud's "Anthropic managed" service, right?**

No. A setup that calls `api.anthropic.com` with an API key is on neither of the Claude services that Google Cloud sells. Those two are Google managed, where Google operates the Claude models as part of Agent Platform (formerly Vertex AI), and Anthropic managed, where Anthropic operates the Claude API as a service sold through Google Cloud. Your app's traffic doesn't fall under either name, so the setup steps for the Google managed service don't describe what it is doing today.